Nutshell CRM, the Claude marketplace listing that connects Claude to a Nutshell customer relationship management account, provides 11 tools. Three names begin with `get_`: `get_entity_custom_fields`, `get_individual_entities` and `get_user`. Six begin with `nutshell_`: `nutshell_events`, `nutshell_leads_report`, `nutshell_list_entity`, `nutshell_list_entity_field_info`, `nutshell_list_entity_from_saved_filter` and `nutshell_saved_filter`. The remaining two have single-word names, `fetch` and `search`.